**System and messages caches lost together: two suspects**

If both the system level and the messages level of a Claude API prompt cache are invalidated between one request and the next, it is worth comparing which web tools each request enabled. Two server tools cause exactly this pattern when they are switched on or switched off: web search and web fetch. The direction of the switch makes no difference, and toggling just one of the pair is enough to invalidate both levels.